# How to Authenticate `ant apply` in GitHub Actions with Workload Identity Federation

In CI, the `ant` CLI's `ant apply` command (version 1.30.0 or later) should use Workload Identity Federation, in which the job exchanges a GitHub OIDC identity token, in place of a stored API key.

**1. Find the target.** The lockfile `claude-lock.json` records the organization and workspace where your Claude API resources live. The CI identity must reach both, since `ant apply` refuses credentials that resolve to another organization or workspace.

**2. Scope the federation rule.** Enable it for one workspace only, the one in the lockfile. The token exchange then needs no workspace ID.

**3. Match the subject.** A job that names the environment `agents-prod` receives a token whose `sub` claim is `repo:<owner>/<repo>:environment:agents-prod`. The rule's `subject_prefix` must match that value. Protect the environment in GitHub with required reviewers and limit it to `main`.

**4. Configure the job.** It needs `id-token: write` to request the token and `contents: write` to push the lockfile commit, along with four variables.

```yaml
environment: agents-prod
permissions:
  id-token: write
  contents: write
env:
  ANTHROPIC_FEDERATION_RULE_ID: fdrl_...
  ANTHROPIC_ORGANIZATION_ID: 00000000-0000-0000-0000-000000000000
  ANTHROPIC_SERVICE_ACCOUNT_ID: svac_...
  ANTHROPIC_IDENTITY_TOKEN_FILE: /tmp/gha-jwt
```

**5. Fetch the token before applying.** This step writes the OIDC token to the file named by `ANTHROPIC_IDENTITY_TOKEN_FILE`:

```yaml
- name: Fetch GitHub OIDC token
  run: |
    curl -fsS -H "Authorization: Bearer $ACTIONS_ID_TOKEN_REQUEST_TOKEN" \
      "$ACTIONS_ID_TOKEN_REQUEST_URL&audience=https://api.anthropic.com" \
      | jq -r .value > "$ANTHROPIC_IDENTITY_TOKEN_FILE"
- name: Apply
  run: ant apply --yes .
```